Forty lines of merge logic sit in the reporting script of a choir sheet-music annotation app. They exist only to collapse Claude usage data into one total per choir, and the developer wants to delete them.

The Usage and Cost Analytics API can return that shape directly. The app uses Linked billing (Claude Platform OAuth, a Beta Service), so every choir has a user profile, the record created in the vendor's organization to link that customer. To get one row per profile:

1. Call the usage endpoint or the cost endpoint, using an Admin API credential.
2. Group by `user_profile_id` and by nothing else.
3. Leave `time_bucket_width` out of the request.

Two cases still need handling. A choir without usage in the time range gets no row, and a row with a null `user_profile_id` belongs to no choir's profile.